Forty people at a logistics company use Claude, and the IT administrator has been asked to get one approved reporting routine into everyone's hands. She does not want to email setup steps to each employee and hope that they follow them.

On Claude Team and Enterprise plans, she can provision skills centrally. Skills are repeatable workflows taught to Claude, and an admin on either plan can deploy them across the whole organization from Admin Settings. Once she provisions a skill, it is enabled by default for all users, so nobody has to switch it on. The default is not a lock: any user can still toggle an individual skill off. Skills also require Code Execution and File Creation to be enabled. Anthropic announced this admin capability on December 18, 2025.